# Choosing a field type for an MCP elicitation form

When a Model Context Protocol (MCP) server asks the user to fill in a form with `elicitation/create`, each property in the form's `requestedSchema` is a `PrimitiveSchemaDefinition`. In specification version 2026-07-28, that type offers four choices. Only `type` is required in the first three.

**For free text, use `StringSchema`.** Its `type` is `"string"`, with optional `title`, `description`, `minLength`, `maxLength`, `format` and `default`.

```json
{"type": "string", "title": "Display Name", "description": "Description text",
 "minLength": 3, "maxLength": 50, "format": "email", "default": "user@example.com"}
```

**For a quantity, use `NumberSchema`.** The `type` is either `"number"` or `"integer"`, and the optional fields are `title`, `description`, `minimum`, `maximum` and `default`.

```json
{"type": "number", "title": "Display Name", "description": "Description text",
 "minimum": 0, "maximum": 100, "default": 50}
```

**For a yes-or-no answer, use `BooleanSchema`.** It sets `type` to `"boolean"` and can add `title`, `description` and a boolean `default`.

```json
{"type": "boolean", "title": "Display Name", "description": "Description text",
 "default": false}
```

**For a pick from fixed options, use `EnumSchema`.** When the user chooses one option, `SingleSelectEnumSchema` applies, as either `UntitledSingleSelectEnumSchema` or `TitledSingleSelectEnumSchema`. When several can be chosen, `MultiSelectEnumSchema` applies, as either `UntitledMultiSelectEnumSchema` or `TitledMultiSelectEnumSchema`. The union has a third member, `LegacyTitledEnumSchema`, which will be removed in a future version in favor of `TitledSingleSelectEnumSchema`.

Two needs have no matching type. A property cannot be a nested object, and it cannot be a general array, since multi-select enums are the only arrays allowed.